**Three settings behind the Anthropic-managed Google Cloud endpoint**

Claude Models on Google Cloud (Anthropic managed) is the Claude API operated by Anthropic and reached through a Google Cloud project. It is a different offering from Google's Vertex AI. Its SDK clients, which are in beta, work from three configuration values: a Google Cloud project ID, an Anthropic workspace ID, and a location. The client assembles the endpoint URL out of them, so SDK code should never contain a hand-written endpoint.

The project ID is resolved in a fixed order. The client first looks at `ANTHROPIC_GOOGLE_CLOUD_PROJECT`. When that variable is absent, it tries `GOOGLE_CLOUD_PROJECT`. When both are absent, it falls back to Application Default Credentials, the mechanism through which the clients obtain their Google access token, and takes the project reported there. That last step works only if the credential type carries a project.

The workspace ID is read from `ANTHROPIC_GOOGLE_CLOUD_WORKSPACE_ID`. It is mandatory unless a base URL has been supplied in `ANTHROPIC_GOOGLE_CLOUD_BASE_URL`, and a client that has neither raises an error.

The location needs the least attention. Its variable is `ANTHROPIC_GOOGLE_CLOUD_LOCATION`, its default is `global`, and `global` is where it should stay.

A typical Python setup exports two variables, shown here with placeholder values, and constructs the client with no arguments:

```bash
export ANTHROPIC_GOOGLE_CLOUD_PROJECT=my-project
export ANTHROPIC_GOOGLE_CLOUD_WORKSPACE_ID=wrkspc_...
```

```python
from anthropic import AnthropicGoogleCloud

client = AnthropicGoogleCloud()
```